Joining a workspace's rate limit overrides to the matching organization-level rows, or to rows from another Claude organization, calls for a column that is identical on both sides and stays that way. A label like `Claude Sonnet 4.x` in `display_name` might be renamed, the `models` list shifts whenever Anthropic moves a model to a different group, and the entry-level `id` is specific to one organization. The value that meets the requirement in Rate Limits API responses from the Admin API is the `rlg_`-prefixed `id` inside the `group` object.